Passing tests don't show a change operating in the real application. To watch it work, Claude Code can start the project's app and drive it, which is the job of the `/run` skill. When Claude Code needs to learn how your particular app is built, launched, and driven from a clean environment, the `/run-skill-generator` skill records that knowledge in a per-project skill, and `/run` and `/verify` both draw on it.